Two hours into a refactoring conversation, Dmitri has lost track of what Claude touched. He scrolls up through dozens of messages and jots file names on a sticky note.

Review Session Changes in the Claude Code VS Code extension gathers that picture for him. The command opens a diff tab of the files Claude edited in the current session. The tab is read-only, so it serves for inspection and not for editing.

Dmitri shouldn't treat the tab as a complete inventory, because it omits some files, such as those changed only by shell commands. A file rewritten solely by a formatter that Claude ran in the shell won't appear there. The command requires Claude Code v2.1.334 or later and has no shortcut. It isn't available in terminal mode, where the editor's Claude icon opens the CLI instead of the chat panel.